**Decision guide: should this Managed Agents session have async tools?**

Async tools are a session setting in Claude Managed Agents, which is in beta under the header `managed-agents-2026-04-01`. Work through these questions before creating the session, since the setting is locked from that point on.

*Do slow tools leave users waiting?* If the agent falls silent for minutes during a tool call and people want to talk to it in the meantime, async tools fit. The agent makes its tool calls from short scripts that it writes, and it can go on working and answering messages while the calls run.

*Are all the models supported?* The configured agent's model has to support async tools. So does the model on each predefined agent listed for subagents or workflows. You also need an agent environment and the newest SDK or CLI version.

*Is the scope acceptable?* The setting is not limited to the primary thread. Subagents and the threads of workflow runs are covered as well.

*Is extra cost acceptable?* Async tools can add runtime and token costs. A session budget limits them, but it has to be in the same creation request that enables async tools. A budget can't be attached afterward.

*Does your design use approvals to stop the agent?* A tool call that waits on your client, such as one that needs your approval, holds up only itself. The agent's other work carries on during the wait. If you count on a pending approval to hold back some other action, reconsider that design before enabling async tools.